A student who would rather listen than write can press record and get a structured summary built by Claude in real time, a feature called live Smart Notes. A student who wants practice can take multiple-choice quizzes and tap "Explain This," where both question and explanation come from Claude. A student who wants to drill can use flashcards made from their own notes, a years-long user request. These are the three types of study material in Notability Learn, part of the Notability app.